**Our chat UI saves the text it builds from Managed Agents `event_delta` events. Now and then a saved reply stops mid-sentence. Is that a bug?**

That is expected behavior, and the fix is to save something else. Live previews, the opt-in feature of Claude Managed Agents that streams assistant text while the model is still generating, are best effort. Under load the server may shed deltas for an event. Your client then gets a contiguous prefix of the text, followed by no more deltas for that event.

The buffered `agent.message`, emitted after the model request finishes, still arrives complete and is the authoritative record. Use the accumulated preview for display only and never treat it as final. Match the buffered message by `id`, throw away the preview, and store the message's content.